A travel itinerary bot behaves oddly after a migration. Some follow-ups return errors, and the developer suspects that a traveler's request is in the conversation twice. The code slices its local history by index and occasionally includes items that were already sent.

The bot uses message threads, a beta Claude API feature (header `message-threads-2026-08-12`) where continue requests append to a conversation held on the server. The API does not compare incoming messages with those it already has, so it offers no deduplication. A resent message can end up in the conversation twice, or the request can fail. One known failure is a continue request whose first message is the previous response, which the thread has already stored.

The slice should begin just after the response named in `previous_message_id`, typically at the next `user` message, and contain nothing older.